Nadia reviews pull requests for her team's Model Context Protocol (MCP) client. A colleague justifies a piece of login-discovery code by linking a design document from July 2025, and she wants to know whether that document still sets the rules.

The document is SEP-985, "Align OAuth 2.0 Protected Resource Metadata with RFC 9728." It is a Standards Track MCP proposal, created on 2025-07-16 by sunishsheth2009 as PR #985. Its status is Final, and it is preserved as a historical record of the design as accepted. Protocol changes made after finalization are not reflected in it.

Nadia can use SEP-985 to understand why the discovery logic was designed as it was. To decide whether the code meets today's requirements, she checks it against the current MCP specification and its changelog, which are authoritative.